**"Claude Code: Add to Chat" in VS Code**

"Claude Code: Add to Chat" is an entry in the right-click menu of the VS Code Explorer, added in Claude Code 2.1.327 (November 17, 2026). Choosing it @-mentions the selected files and folders in the Claude Code chat. The same VS Code release also trimmed the IDE connection, removing unused tools including openFile, saveDocument, getOpenEditors and related ones.